# One call or a session: MCP Inspector `--cli` compared with mcpdo

Two command-line routes lead to an MCP server through the MCP Inspector tooling, and they differ in how long the connection lives.

| | `--cli` | `mcpdo` |
| - | - | - |
| Connection | Made again for each invocation | Held open across calls |
| Fits | A single check | Multi-step flows over one session, watching a log, an agent using tools mid-session |

## A single check

CLI mode can run straight from the Inspector's Docker image. It takes an ad-hoc target, which is a positional stdio command or `--server-url <url> --transport http`. With an HTTP target, listing tools looks like this:

```bash
docker run --rm ghcr.io/modelcontextprotocol/inspector --cli \
  --server-url https://api.example.com/mcp --transport http --method tools/list
```

## A session

With `mcpdo`, you connect once and address the connection by name:

```bash
mcpdo connect my-server
mcpdo @my-server tools/call --task start_job size:=large
mcpdo @my-server tools/call get_job_report
mcpdo @my-server logging/tail
mcpdo disconnect my-server
```

The `--task` call, task-augmented on a legacy connection, blocks until the task is done. `logging/tail` keeps running until Ctrl-C.

Choosing `mcpdo` brings three behaviors to plan for. Calls on one connection run one at a time, so other shells using the same connection queue. A daemon owns the connection; it launches automatically and exits roughly a minute after the last connection is closed, and it deserves a closer read before use on a shared machine. Finally, a daemon that survives an Inspector upgrade is rejected with `daemon_version_mismatch`, which `mcpdo daemon stop` clears, since the following command starts a new daemon.